Tool use with Claude, the feature that gives the model access to outside information, runs as several back-and-forth communications between the developer's server and Claude. The flow has four steps. In the initial request, the server sends a question with instructions on getting extra data. In the tool request, Claude asks for the specific data it needs. During data retrieval, the server runs code to fetch it. In the final response, Claude answers using that data. The Claude Academy course on Claude with Amazon Bedrock builds its implementation around this sequence.